**Timeline: a fund's first screening with deal-screening, and the next one**

This sequence follows the instructions in the `deal-screening` skill from Anthropic's private-equity plugin in the anthropics/financial-services repository.

**A teaser arrives.** An associate triaging inbound materials types "triage this teaser". That phrase is one of the skill's triggers, along with "screen this deal", "review this CIM", "should we look at this" and "deal screening". The skill also serves for reviewing new deal flow and for deciding whether a first call is worth taking.

**Criteria come first.** Because this is the fund's first screening, the skill has Claude ask upfront for the fund's investment criteria, which supply the targets for the screen.

**Step 1.** Claude extracts the deal facts from the teaser.

**Step 2.** The deal is screened in a table with the columns Criterion, Target, Actual and Pass/Fail. Its ten rows are revenue range, EBITDA range, EBITDA margin, growth profile, sector fit, geography, deal size / EV (enterprise value), valuation (x EBITDA, a multiple of earnings before interest, taxes, depreciation and amortization), customer concentration and management continuity.

**Step 3.** A quick assessment follows.

**Step 4.** The work is written up as a one-page screening memo.

**A later deal.** The skill instructs Claude to save the screening criteria in memory once the user has confirmed them, so that they are available for future deals. When a CIM (confidential information memorandum) arrives afterward, the same four steps run against the saved criteria.